Nadia leads product for a five-person team building a booking app. Her quarterly plan lists far more work than the team has hours for, and her director suggests that everyone simply stretch a little.

The roadmap-update skill in Anthropic's product-management plugin, found in the GitHub repository anthropics/knowledge-work-plugins, addresses this case. When roadmap commitments exceed capacity, meaning the work a team can actually do in the period, the skill says something must give. Its instruction is: "Do not solve capacity problems by pretending people can do more — solve by cutting scope."

For Nadia, the method is to estimate real capacity first, starting from engineers and time period and subtracting overhead such as meetings, on-call rotations and holidays. She then removes work until the plan fits what remains.